**Is there a shortcut in Ruby so that I ask Claude a math question, my function gets called, and I can watch the exchange?**

Yes, the tool runner in the Anthropic Ruby SDK does this. A tool is code of yours that Claude can use, and the runner handles the tool execution loop automatically, so you don't write that loop yourself. It sits in the beta namespace as `anthropic.beta.messages.tool_runner`. Pass an instance of your tool in `tools`, then chain `each_message` to see each message.

```ruby
anthropic = Anthropic::Client.new

class CalculatorInput < Anthropic::BaseModel
  required :lhs, Float
  required :rhs, Float
  required :operator, Anthropic::InputSchema::EnumOf[:+, :*]
end

class Calculator < Anthropic::BaseTool
  input_schema CalculatorInput

  def call(expr)
    case expr.operator
    when :+ then expr.lhs + expr.rhs
    when :* then expr.lhs * expr.rhs
    end
  end
end

anthropic.beta.messages.tool_runner(
  model: Anthropic::Model::CLAUDE_OPUS_5_6,
  max_tokens: 1024,
  messages: [{role: "user", content: "What's 15 * 7?"}],
  tools: [Calculator.new]
).each_message { |message| puts message.content }
```